**Q: Where does the legal-clinic plugin keep the items awaiting professor review, and what does it record about each one?**

The supervisor-review-queue skill in Claude for Law School Clinics, from Anthropic's claude-for-legal repository, stores its queue at `references/review-queue.yaml`. The queue is used only by clinics whose supervision style is "formal review queue". An entry looks like this:

```yaml
- id: Q-001
  type: "draft"  # intake | draft | memo | status | client-letter
  client: "[name or ID]"
  student: "[name]"
  submitted: [timestamp]
  flags:
    - rule: "Court filing"
      detail: "Eviction answer — always queued"
  content_path: "[path to the document]"
  status: "pending"  # pending | approved | edited-approved | returned
```

The `type` is one of intake, draft, memo, status or client-letter. Each flag pairs a `rule` with a `detail`. The `content_path` points to the document, and `status` is pending, approved, edited-approved or returned.